**I'd like a record of prompts and completions for our Claude traffic on Google's managed offering, but a teammate insists that enabling logs hands our content to Anthropic. True? And how long should we keep them?**

Your teammate is mistaken about logging. For Claude Models on Google Cloud (Google managed), prompts and completions are logged with Agent Platform's request-response logging service, and switching it on gives neither Google nor Anthropic any access to your content. The mix-up may come from data sharing, a separate setting for Claude Opus 5.6 that does let Anthropic access prompts and responses for that model.

On duration, Anthropic's recommendation is to hold at least the most recent 30 days of logs. They help you understand your activity and look into possible misuse.